**The two endpoints of the Usage & Cost Admin API**

The Usage & Cost Admin API for the Claude API has two main endpoints. The Messages Usage API returns token-level usage data and offers flexible grouping. The Cost API returns financial data in USD, with breakdowns by service. One reports consumption in tokens and the other reports money. Priority Tier costs use a different billing model and never appear in the Cost API, although Priority Tier usage can be tracked through the Messages Usage API.